**Which error codes should my handler expect from the plugin archive download, and where in the response are they?**

Download Plugin Version Archive, the Plugins API endpoint at `GET /v1/organizations/plugins/{plugin_id}/versions/{version}/content` for Claude Enterprise organizations, puts its specific codes in `error.details.error_code` in the response body. There are three. Both `cmek_key_disabled` and `cmek_key_network_blocked` arrive with HTTP status 400, so the status alone will not tell them apart and your handler should read the code. The third, `sandbox_egress_restricted`, arrives with HTTP status 403. The endpoint can also return the Claude API's general HTTP errors, which any method can produce.